# Annotated incident log: a suspected connect token copy on a Claude Enterprise MCP tunnel

This sample log follows the first minutes of a leak response. A connect token is the credential that a cluster or host uses to stay connected to the MCP tunnel.

**09:02** An engineer notices that a screen share may have shown a connect token. Nobody can say whether anyone copied it.
*Note: proof isn't required. Suspecting that someone copied a setup or connect token starts the response, just as finding one where others can read it does.*

**09:04** An Owner opens the tunnel's page immediately.
*Note: the urgency comes from what the token allows. A person holding a copy could take requests meant for the organization's MCP servers.*

**09:05** The Owner looks for a **Beta** badge or a **Beta token** and confirms that a **Connect tokens** section exists. No badge, no Beta token, and the section is present.
*Note: this case is checked first. Any one of those three signs would have meant starting with the research preview tunnel response.*

**09:08** Only the connect token could be exposed. Under **Connect tokens**, the Owner matches the partial **Token** value and picks **Revoke** in the three-dot menu. The first attempt succeeds.
*Note: had the revoke failed twice, the team would have moved to the compromised MCP tunnel procedure.*

**09:09** Two clusters shared that token.
*Note: each cluster or host using a revoked connect token disconnects until it gets a new one. The team doesn't wait for the token's open connections to end.*

**09:10** The certificate and token check begins. New connect tokens are deployed after it.